**One of our devs works from her apartment and sometimes her phone hotspot. Fine to just add those two IPs to the Claude allowlist and forget about it?**

You can add them, but don't count on them lasting. Home and mobile addresses can often change with no notice. Claude's IP allowlist (in beta) compares each covered request's public address with your entries, so once her provider assigns a different address, the old entry no longer matches and she is blocked.

She would then see the page **Your current network can't access this organization**. To get back in, she can connect through a listed office network or VPN, or an admin or owner on a listed network can add her new address. In Claude Enterprise, only an owner or primary owner can make that edit.